When every deck, memo and analysis produced through the Claude API should look and work the way your organization does things, the feature to reach for is Agent Skills. Three typical company jobs suit it: putting brand formatting on documents, fitting reports and notes to house templates, and carrying out in-house analytical procedures. You package the instructions, scripts and resources in a folder with a `SKILL.md` file, upload it as a custom Skill, and reference it in Messages API requests that also enable code execution.